After a same-stack uplift, some tests that pinned the old version's behavior may fail on the new version. Each counts as a difference rather than a bug in the test, and the decision belongs to a person, never to Claude. The options are fixing the code, updating the test, or approving it in `BASELINE.md` under the heading "Approved differences", with the columns `| Test | Reason |`. In the code-modernization plugin for Claude Code, `modernize-verify` runs this comparison for the system `$system`:

```
python3 "${CLAUDE_PLUGIN_ROOT}/scripts/baseline_diff.py" analysis/$system/BASELINE.md --junit <results folder>
```